Describing a plain JSON schema in Java for Claude's structured outputs (responses that follow a supplied schema) is done one key at a time. Wrap each value, whether a string, map, list or boolean, in `JsonValue.from(...)`, then register it under its schema key with `.putAdditionalProperty(...)`. In the Claude Java SDK, those calls are chained on the builder returned by `JsonOutputFormat.Schema.builder()`.

```java
Map<String, Object> properties = new LinkedHashMap<>();
properties.put("email", Map.of("type", "string"));
properties.put("demo_requested", Map.of("type", "boolean"));

JsonOutputFormat.Schema schema = JsonOutputFormat.Schema.builder()
    .putAdditionalProperty("type", JsonValue.from("object"))
    .putAdditionalProperty("properties", JsonValue.from(properties))
    .putAdditionalProperty("required", JsonValue.from(List.of("email", "demo_requested")))
    .putAdditionalProperty("additionalProperties", JsonValue.from(false))
    .build();
```